**Q: I keep seeing Warp mentioned next to Claude Code. What is it, exactly?**

Warp is a software startup based in North America and a customer of Anthropic's Claude Platform. It is building what it calls an agentic development environment, meaning a workbench where developers run, manage and scale agents. The product is grounded in an open-source terminal, which had over 60k GitHub stars according to Anthropic's Warp case study. The connection to Claude Code is direct: Claude Code is one of the coding agents that developers run in Warp, and Warp provides a modern environment for running it locally. Warp also defaults to Claude models for advanced coding.